**Earlier reasoning disappears partway through a Claude API conversation**

When a model such as `claude-opus-5-6` replies without the reasoning held in a conversation's earlier thinking blocks, one possible cause is a change in end-customer attribution. The Claude API discards thinking blocks that come from another account, and it can treat blocks the same way after a request moves to or from a user profile whose `access_type` is `passthrough`. Omitting the ID counts as a move, as does substituting a different one. The remedy is to keep the `anthropic-user-profile-id` header set to one `passthrough` ID for the whole conversation.